If the same kind of side task keeps coming up in Claude Code, you can define a specialist worker once and reuse it. You also decide which tools that worker may use. It runs within a session, keeps the task in its own context, and hands back a summary. Claude Code calls these user-defined specialists custom subagents.